**Beta tool runner: message threads by default**

The beta tool runner in Anthropic's SDKs uses a message thread by default, under two conditions: the SDK release ships the message thread helper (for example Python `anthropic` 2.2.0 or later), and the platform supports threads. A message thread is a beta Claude Messages API feature that keeps the conversation on the server briefly so that later requests send only new messages. The runner's thread is set to `continue_unthreaded`. After a `thread_unsupported_request` error, it re-sends that turn, and every later turn, without `thread`.